**What can each role delete? Questions about EFS storage on Amazon S3**

Customer-owned storage in Enterprise Frontier Safeguards (EFS, in beta) holds Sealed Safety Data in your own S3 bucket, which Anthropic accesses through IAM roles named by their endings. Their deletion powers differ.

*Does `maintenance` erase data?* It adds delete markers to objects under `slab/`, `media/`, and `slab-manifest/`, where it also reads and writes, but it never removes an object version. It lists those prefixes plus `inventory/`, reads the inventory reports and the bucket's configuration, and can list unfinished multipart uploads across the whole bucket.

*Which role permanently removes media?* That is `media-erasure`, whose only abilities are listing `media/` and permanently deleting object versions there. It has no access to the KMS key.

*What does `verify` delete?* It deletes test objects and their versions under `verify/`, where it also writes, reads, and lists versions. It reads the bucket's configuration, lists `inventory/`, and reads the report manifests there. Its key permissions are `kms:GenerateDataKey`, `kms:Decrypt`, and `kms:DescribeKey`.

*Can Transcripts be deleted?* The `transcripts` role writes them under `transcripts/` and can list and permanently delete their versions, though it cannot read one.

*Can `review` remove my team's responses?* No. It reads and lists `review-responses/` but cannot write, alter, or delete a response, and it cannot read a Transcript. It can permanently delete Safety Cases, summaries, and Safety Notices. It writes, reads, and lists cases under `review-cases/`, and writes summaries to `review-summaries/` and notices to `review-notices/`.

The `maintenance`, `transcripts`, and `review` roles each hold `kms:GenerateDataKey` and `kms:Decrypt`. For `maintenance`, `media-erasure`, and `verify`, the permissions also cover matching prefixes under `safeguards-data/`.